**`ZoomMtg.mute`, `ZoomMtg.muteAll` and `ZoomMtg.sendChat`**

`ZoomMtg.mute`, `ZoomMtg.muteAll` and `ZoomMtg.sendChat` are audio and chat methods in Client View, the full-page option of the Zoom Meeting SDK for Web. `mute` takes a `userId` together with `mute: true`, while `muteAll` takes `muteAll: true`. `sendChat` accepts a `message` and a `userId`, and a `userId` of `0` addresses the message to everyone.

```javascript
ZoomMtg.mute({ userId, mute: true });
ZoomMtg.muteAll({ muteAll: true });
ZoomMtg.sendChat({ message: 'Hello!', userId: 0 }); // 0 = everyone
```